`compact-2026-09-04` is the beta required by the Claude SDK tool runner's methods for compacting at a time you pick. Those methods are `compact_before_next_turn()`, in `anthropic` 1.7.0 and later, and `compactBeforeNextTurn()`, in `@anthropic-ai/sdk` 0.127.0 and later. The runner is itself a beta helper that automates Claude's tool-calling loop. The server-side compaction beta `compact-2026-01-12` does not serve for these two methods. Supported models and platforms appear under Availability at `https://platform.claude.com/docs/en/build-with-claude/compaction-on-demand`.